Bolt presents a generated design system as a browsable library that holds all of a company's components, sections and pages in one place. StackBlitz, Bolt's maker, was deliberate about not making Bolt the source of truth for that design system. When a team changes its design system on its own side, it can return to Bolt and reindex, and the design system agent performs an incremental update.